The Prior Authorization Review skill's template guide, in the anthropics/healthcare repository, offers three tips on the content of notification letters. It advises making sure that required regulatory disclosures are present, with appeal rights for denials as its example. It recommends customizing per payer type by creating separate templates for Medicare, Commercial and Medicaid. It also says to replace the placeholder letterhead with the organization's own.